**Q: Will policy-monitor run every week by itself once I install the privacy-legal plugin?**

No. The `policy-monitor` skill, part of the privacy-legal plugin in Anthropic's claude-for-legal repository, checks whether a privacy policy still matches what the team actually does. Weekly is the cadence it recommends, but you supply the trigger. Put a recurring reminder in your own scheduler, such as a calendar, a task manager or CI, to run this command:

```
/privacy-legal:policy-monitor
```

With no argument, the command runs the sweep of saved outputs. Scheduled execution requires a scheduled-tasks integration, and the privacy-legal plugin does not bundle one.